A link that allows whoever holds it to submit data is created each time a supplier request is made in the Claude marketplace plugin for the EU Deforestation Regulation. The listing describes the person able to submit as the link's holder, and it counts this among the tool effects that go beyond reading. The plugin that creates these links is EUDR compliance.